# Troubleshooting: a Claude Science plugin can't reach a site after an update

**Symptom.** After one of the Claude Science plugins in Claude updates, a task doesn't work because Claude can't reach a site.

**Likely cause.** The update added a site. In that case the plugin itself updates, but the new site waits until someone allows it. Anything that uses the site may not work in the meantime.

**Fix on Pro, Max, and Ultra plans.** On claude.ai or in the Claude desktop app, open claude.ai/science or **Settings > Capabilities**. Find the notice about new resources, select **Review**, and then select **Allow sites** (or **Allow site**). All the new sites listed are allowed together.

**Fix on Team and Enterprise plans.** An Owner opens **Organization settings > Claude Science** or **Organization settings > Capabilities**, selects **Review** on the same notice, and selects **Allow sites** (or **Allow site**).

**Fix from the chat.** A card may appear under Claude's reply when it can't reach a new site. If it does, select **Review** there. Team and Enterprise plans require Owner access for this. Once the sites are allowed, wait a minute and then select **Try again**.

**Why it can work elsewhere.** The wait applies to code that runs in the cloud. Code on a server, lab machine, or cluster that you connect may reach a new site before it is allowed, for example over SSH or with the sandbox off. Code in the cloud may also reach it early if your network settings already name that site.